**From `"claude-opus-5-6"` to `claude-opus-5-6`**

A string value taken from a Claude API response prints with JSON quotes around it, which gets in the way when the next shell command needs the bare text. Users of `jq` know the fix as `jq -r`. The `ant` CLI provides the same behavior through `-r`, whose long form is `--raw-output`:

```bash
ant models retrieve --model-id claude-opus-5-6 --transform id -r
```

Here `--transform id` selects the field with a GJSON path, and `-r` removes the quotes.